Quoting is handled on the API side when a download report is turned into text, which is why a rendered line shows `Saved to "/home/user/downloads/price-list.csv"` although the executor added no quotation marks to the value. Embedded double quotes and backslashes are escaped in the same pass. For the Claude API's browser use tool (`browser_toolset_20260801`), the rule is to send these values without pre-escaping, and it covers three download entry fields in `state_changes`: `url`, `path` and `error`.